**Cases where one reference photo is enough**

A person talking at the camera with no product or accessory in frame needs just the avatar selfie as `@Image1`, and more images only add noise. A subject with a single good photo is handled the same way, without padding from tiny, blurry or partial-body shots, on the principle of quality over quantity. A generic brand mood image is also left out. These are the three situations in which the QuickDesign skill tells Claude not to use multi-reference with nano-banana-2 or Seedance 2.0 R2V (reference-to-video).